# iOS services turned off in simulators

iOS services such as iCloud and push notifications can be turned off by Claude Code Desktop when it boots an iPhone or iPad simulator and those services are unused. The purpose is to save memory. Most of the services turn on automatically when an installed app needs them, and one that is still off can be turned on manually. This behavior requires Claude Desktop v19.28495.0 or later and is part of the iOS Simulator pane, in public beta on macOS.